**`resource.uri` is an identifier, not a path**

`resource.uri` is the field that identifies the content of a resource block, the block a Claude Agent SDK custom tool uses to embed content in its result. The SDK does not treat it as a path to read, so the handler has to supply the content inline. In this Python handler return value, the SDK doesn't read from `file:///tmp/report.md`; the Markdown in `text` is the actual content.

```python
return {
    "content": [
        {
            "type": "resource",
            "resource": {
                "uri": "file:///tmp/report.md",  # Not a path the SDK reads
                "mimeType": "text/markdown",
                "text": "# Report\n...",  # The actual content, inline
            },
        }
    ]
}
```